**The calendar service refused the event. What should the agent send next?**

It should send the refusal itself. An agent that runs its own Claude API tool loop will meet rejected guest lists and badly formed dates, and stopping the process leaves the user with no answer. Passing the error text back gives the model, such as `claude-opus-5-6` in an example calendar agent, three options: fix the input and call again, put a clarifying question to the user, or describe the limit it hit. The text travels in a `tool_result` block flagged with `is_error: true`.